Questions about a website's or app's sessions, users, new users, engagement or conversions/key events in Google Analytics 4 (GA4) go, in the Windsor.ai for CRM & Pipeline plugin for Claude, to the `google-analytics-4` skill. When the question concerns GoHighLevel CRM data instead, such as appointments, campaigns, deal value, contacts, opportunities or pipeline stages, the skill that analyzes it is `gohighlevel`.